**Q: So my bookkeeper mentioned the tax-season-organizer skill in Anthropic's Small Business plugin. What does it actually produce for me?**

There are two modes. The first calculates quarterly estimated US federal tax, starting from the year-to-date net income recorded in your ledger (your accounting system, such as QuickBooks or Xero). The second is year-end 1099 prep. In that mode Claude scans the ledger, PayPal and Stripe for contractors who were paid USD 600 or more, then compiles two things: a list of candidates for a 1099-NEC, and an action list of records that lack a W-9 or EIN. Both outputs are prep material for your accountant, not tax advice.